**Q: Most of my Fastly work is on the security side. I believe the general platform skill in the Fastly Agent Toolkit includes WAF and TLS topics. Is that correct?**

Yes. The Fastly platform knowledge skill, one of six skills in Fastly's plugin on the Claude marketplace, covers WAF and TLS, and it covers DDoS as well. Its scope is wider than security, though. The same skill deals with services, caching, purging and API usage, which makes seven topics in all. Work with the Fastly CLI is not folded into it, because the Fastly Agent Toolkit has a separate skill for Fastly CLI operations.